A company that pulls Model Context Protocol (MCP) server data from registry.modelcontextprotocol.io can credit its origin, as in "Acme Inc. keeps its data up to date by automatically pulling data from the Official MCP Registry." It cannot claim to have partnered with the Registry, present its own site as the Registry's website, or call itself the premier destination for viewing the Registry's data. The name has to point clearly at the Registry, with no suggestion of affiliation, endorsement or sponsorship. This limit is the Branding rule in the Official MCP Registry Terms of Service, which govern the preview service.